**Four ways a disabled telemetry destination is explained**

Four attributes describe the disabling of an OpenTelemetry destination managed with the Anthropic Terraform provider: `sustained_failure`, `redirect`, `invalid_address` and `caller`. None of them can be set in a configuration, because each is read-only. Together they tell apart a destination that a caller disabled from one that the API disabled, and they give the API's reason in the second case. They are the nested attributes of `state.disabled.reason` on the `anthropic_telemetry_destination` resource, giving full paths such as `state.disabled.reason.sustained_failure`.